# Glossary: terms for building on Claude's browser use tool

**Browser use tool.** A client toolset, declared as `browser_toolset_20260801` in a Messages API request, through which Claude navigates, reads and acts on webpages. The browser belongs to your application, which executes every call.

**Member.** One tool inside the toolset, such as `navigate`, `left_click` or `screenshot`.

**Whole-input streaming.** The only streaming behavior this toolset supports. In a streamed response, a member call's `input` is not split into fragments; one `input_json_delta` carries all of it.

**Element reference.** An identifier such as `ref_3` that points to an element on the current page. References are best-effort. Virtualized lists, interfaces rendered on a canvas and pages that re-render on scroll might not expose stable ones. On such pages a supported model, for example Claude Sonnet 5.5, falls back to screenshots and clicks at coordinates.

**SDK browser toolset.** A class in the Python and TypeScript SDKs, in beta. The SDK runs the loop along with whichever checks you configure.

**Driver.** The code that controls the browser for the SDK toolset. You can start from a partner's driver or write one in Python or TypeScript. The `browser-toolset` directory of `anthropics/claude-quickstarts` holds a minimal example that steers Chromium over the Chrome DevTools Protocol. It is not production code.

**Zero data retention (ZDR).** A retention arrangement for which the browser use tool is eligible, with restrictions for Covered Models. Screenshots, page text and tab state that you return count as API request content. They fall under your ZDR arrangement if one exists, and under the standard retention policy otherwise.